**Slicing a string with Claude's character citations (Python)**

Python slices leave out their end position, and Claude API citations of plain text documents do the same, so the two numbers in a citation can be used without adjustment.

```python
text = "The grass is green. The sky is blue."

text[0:20]   # "The grass is green. "
text[20:36]  # "The sky is blue."
```

The first result is 20 characters long because the cited text includes the space after the period. These ranges match the API's citations for the two sentences. The numbers come from `start_char_index` and the exclusive `end_char_index` of a `char_location` citation.